**Set Connector Request Block: what the endpoint does**

Set Connector Request Block is an endpoint of the Claude API's Connectors API, called as `POST /v1/organizations/connector_request_blocks/{directory_connector_id}`. It blocks one directory connector, meaning a connector listed in the connector directory, for the whole organization. No member needs to have asked for the connector first: the block can be set whether or not a request exists. The Connectors API is in beta, needs the header `anthropic-beta: ce-connectors-2026-09-16`, and serves Claude Enterprise organizations only, excluding those with HIPAA readiness enabled.